**cloudflared in my Claude Platform MCP tunnel stack prints warnings about UDP receive buffer sizes. I assume that's the error breaking my tunnel, so I need to fix it first, right?**

No, that message isn't an error. When cloudflared warns about UDP receive buffer sizes in an MCP tunnel stack (research preview on Claude Platform), it is giving a tuning hint for QUIC. You shouldn't treat it as the explanation for a failed connection.

If the tunnel really isn't connecting, keep reading the cloudflared logs and check the common causes instead. The `TUNNEL_TOKEN` may be missing, expired, or copied incorrectly, or a firewall may be blocking outbound TCP/UDP on port 7844 to the tunnel edge.